# Practice problems: predicting when a scheduled deployment fires

Work through these using the rules for Claude Managed Agents scheduled deployments (beta), which start agent sessions on a recurring `schedule` made of a cron `expression` and a `timezone`.

**Problem 1.** Decode `"0 20 * * 5"`.

*Answer.* Expressions are standard POSIX cron with five fields in the order `minute hour day-of-month month day-of-week`. Minute 0, hour 20, day-of-week 5 means Fridays at 8:00 PM. The Claude Console can generate and validate such expressions.

**Problem 2.** What form does `timezone` take for a team in California?

*Answer.* An IANA timezone identifier: `"America/Los_Angeles"`.

**Problem 3.** A deployment has `"0 20 * * *"` in `America/New_York`. Does its local firing time differ between January and July?

*Answer.* No. Matching is done against the literal wall clock, so it fires at 8:00 PM local time in EST and in EDT alike.

**Problem 4.** The expression is `"0 2 * * *"` in the same zone. What happens on the spring-forward day?

*Answer.* Nothing fires, because 2 AM doesn't exist on that day and nonexistent times are not triggered.

**Problem 5.** A daily schedule lands on a local time that occurs twice on the fall-back day, and the deployment has a budget amount of `"500"`. What is the possible spend that night?

*Answer.* The schedule fires twice. The amount is in cents, so the cap is $5, and it is copied onto each session separately. Two sessions can spend about $10 together.

**Problem 6.** How are problems 4 and 5 avoided?

*Answer.* When a missed or duplicated execution is unacceptable, pick a time outside the 1–3 AM local window or use UTC.